A neighboring contractor keeps driving trucks across a warehouse company's lot and dumping gravel there, and the company's counsel needs to outline a claim. Anthropic's claude-for-legal repository offers a starting list in the element templates of the claim-chart skill, part of its litigation-legal plugin. For trespass to land, the template draws on Restatement (Second) of Torts § 158 and gives three baseline elements: the plaintiff's possession of the land; the defendant's intentional entry, or causing entry of a thing; and the absence of consent or privilege. The trucks and the gravel both bear on the second element, since it covers causing a thing to enter. Any permission the company once gave bears on the third. Because the list is a baseline, counsel confirms it against the jurisdiction's pattern jury instruction or statute before mapping evidence.